`bash` is one of the built-in tools that a worker runs for a self-hosted Claude Managed Agents session, and calling it normally causes no pause. The exception comes when about 3 minutes pass without any worker taking the call. The session then pauses with a `stop_reason.type` of `requires_action` and stays paused until a worker returns the result. No reply from your code is expected. Leave the event stream open, because the turn picks up again when a worker runs the call.